# Decision Guide: Zoom Phone Data Is Missing or Repeated

"Forum-Derived Top Questions (Phone)" is a checklist of the most common recent Developer Forum questions about Zoom Phone integrations. It belongs to the phone skill of the Zoom plugin, a partner-built Claude plugin in the anthropics/knowledge-work-plugins GitHub repository. Three of its entries concern incomplete or duplicated data, and the right one depends on what has gone wrong.

**If expected call events never arrive,** the webhook entry applies. Validate the scope of the event subscription and look at the webhook logs before blaming delivery.

**If an event arrives more than once,** as missed-call events sometimes do, the same entry says to expect retries and occasional variance in ordering. Implement idempotency, meaning that a repeated event has no additional effect, keyed by event ID or call identifiers. Webhooks should be acknowledged quickly with `200` or `204` and processed asynchronously.

**If records seem absent from `/phone/users` or a call list endpoint,** use the pagination entry. Always follow `next_page_token` until no pages remain, and leave the query filters unchanged between requests. Deduplication and page-audit logging serve to detect loops or repeated pages.

**If fields are missing after a move from `call_logs` to `call_history`,** or an analytics pipeline broke at that point, the migration entry applies. The checklist calls this change a schema migration, not a drop-in endpoint swap. Map the legacy fields to current call history and call element fields, store both legacy and new IDs during the transition for reconciliation, and revise any reports that depended on removed fields.